A missing picture or a link where a video used to be is expected in work moved from the standalone Claude Design site to Claude. Images linked from another website need adding to the project before they display. YouTube and Google Slides embeds don't play and are usually replaced by a link. Uploaded video files of up to 32 MB travel with the project. On-page playback from other sites is limited to the Google Drive, Vimeo and Loom players, for signed-in Claude users able to open the video, and the HIPAA-ready configuration rules out even those.